**`onUserAudioStatusChange`**

`onUserAudioStatusChange` is an audio callback in the Zoom Windows Meeting SDK that receives an `IList<IUserAudioStatus*>*`. The implementation in the partner-built Zoom plugin's example returns early when that pointer is null. Otherwise it walks the list with `GetCount()` and `GetItem(i)`, and for each `IUserAudioStatus` it reads `GetUserId()` and `GetStatus()`, the latter giving an `AudioStatus` value.

```cpp
void AudioEventListener::onUserAudioStatusChange(IList<IUserAudioStatus*>* lstAudioStatusChange) {
    if (!lstAudioStatusChange) return;
    
    int count = lstAudioStatusChange->GetCount();
    for (int i = 0; i < count; i++) {
        IUserAudioStatus* audioStatus = lstAudioStatusChange->GetItem(i);
        unsigned int userId = audioStatus->GetUserId();
        AudioStatus status = audioStatus->GetStatus();
        
        std::cout << "[AUDIO] User " << userId << " status changed: " << status << std::endl;
    }
}
```